`Claude · via <your name>` is the label that readers of a comment thread see on replies posted from your Claude Code session. It appears on artifacts, the live web pages Claude Code publishes to claude.ai. Claude can reply to or resolve a thread only if you activated it, which you do by commenting with **Send to Claude** selected or by mentioning `@claude`. A thread that nobody activated stays open until a person resolves it on the page. Comment replies need Claude Code v2.1.221 or later.